**I want to leave a note on a customer's thread for a coworker. With the Conversations & SMS for GoHighLevel plugin, will the customer end up seeing it?**

No, the note stays with the team. The `comment-for-team` skill in MakeBox's Conversations & SMS for GoHighLevel plugin adds an internal comment to a GoHighLevel conversation, and only the team sees that comment. If the note is meant for one coworker in particular, the skill can include a mention of that colleague, though the mention is optional. Its description ties it to requests such as "tell the team," "add an internal comment," or asking to tag or mention someone. Messages meant for the customer go through a different skill, `reply-in-conversation`.